**How to give managed hooks a dependable environment in Claude Code**

These steps are for an administrator whose machines run sec-default, the Claude Code mod that keeps an organization's settings out of reach of the plugins a person installs.

1. **Set the variables your hooks rely on in managed `env`.** That is how an organization pins them. Because such a variable is the organization's to decide, sec-default refuses a person's plugin that calls `$.env.set` to change or remove it.

2. **Define the hook so that it counts as the organization's.** The qualifying kinds are a hook in managed settings, a hook of a plugin that managed settings install, and the managed status line and file suggestion commands. Such a command starts from the environment, and is wrapped in the `CLAUDE_CODE_SHELL_PREFIX`, as both stood before any `$.env.set` write by a person's plugin in this process. A managed HTTP hook's header variables and the time allowed to session-end hooks are read the same way. Values written by an organization's plugin, or put in place by a later settings reload, still reach the hook.

3. **Install plugins in place instead of only enabling them.** A plugin is one that managed settings install only when it is read in place from a folder those settings name. If the settings merely enable it by id and it loads from a copy on the person's machine, whether a marketplace download or the person's own folder under that id, neither its hooks nor its writes are treated as the organization's.

4. **Allow for the starting environment.** According to the sec-default README, the person still decides what Claude Code starts in. `PATH`, `LD_PRELOAD` and `CLAUDE_CODE_SHELL_PREFIX` are theirs to set before launch and in their own settings files, and a managed hook starts from that environment like every other child.